Tomás leads a small team at a design agency and runs a monthly lunch where everyone watches a technical talk together. He wants sessions given by Anthropic's own staff and needs titles to put to a vote.

The recordings from Code with Claude London, held on May 19, 2026, give him a shortlist. Recorded Anthropic sessions from that event included the opening keynote and these talks:

- "What's new in Claude Code"
- "Beyond the basics with Claude Code"
- "Memory and dreaming for self-learning agents"
- "Picking the right model"
- "Designing with Claude: From prompt to production"
- "How to get to production faster with Claude Managed Agents"

All of them are listed at claude.com/code-with-claude/london. For his designers, Tomás puts "Designing with Claude: From prompt to production" at the top of the ballot, with "Picking the right model" as the second choice.